**Q: I work for a government agency. Another agency already applied for Enterprise Frontier Safeguards, so does "one application" mean we're covered?**

It doesn't. Each government agency applies separately for Enterprise Frontier Safeguards (EFS, in beta), so yours submits its own application in the Verification Portal, Anthropic's site for applying to programs.

For companies, the rule is one application for the whole company. It normally comes from the organization where you plan to use EFS or the data retention exemption, which concerns Covered Models, the models that require data retention. A company that serves customers from a separate organization applies from that one instead. On Claude Platform, other Claude organizations can be linked after approval.